**Reading a change to CLI operation permissions in the Compliance API**

To see how a user's CLI operation permissions setting looked on either side of a change, compare two fields in the activity feed of Anthropic's Compliance API at `GET /v1/compliance/activities`. The state just before the change is in `previous_value`, and the state just after is in `current_value`. Each field has the shape `map[string]`, may be null, and may be left out. They belong to an entry in the `updates` array of a `claude_user_settings_updated` activity, and the entry's type is `cli_op_permissions_enabled`.